**I always open Claude first when I need to think through a new idea, since it gets me past the blank page. Any reason not to?**

AI Fluency for Scientists, a beta course on Claude Academy, advises the opposite order when the thinking is the point: do your own thinking first and bring in the AI second. It gives two reasons. You will see things the AI can't, and you will judge its answer better. The advice carries that condition, so it applies to work where the thinking itself is what matters. The course has you practice it by writing rough notes alone for five minutes before putting the same question to Claude.